# How Claude Tag works with GitHub repositories

Claude Tag brings GitHub work into Slack, where a person addresses Claude with an `@Claude` message. It does three kinds of repository work: it reads code to answer questions in a thread, it watches pull requests that someone names, and it hands back changes as draft pull requests.

**Access comes first.** An admin grants a repository to the Slack channels that need it, and Claude works only with the repositories granted for the channel where it is asked. A question about that code works in those channels and nowhere else. By default anyone in a granted channel can ask, although an admin can restrict who is allowed to use Claude.

**A request is a message.** The person posts it in the channel or thread where the question already lives. Claude clones the repository into an isolated workspace, reports progress in that thread, and delivers the result in the same place.

**The repository has to be named.** Each session begins with nothing checked out, and Claude clones a repository when the request names it. For that reason the name belongs in the first message:

```text
@Claude in acme/data-pipeline, how does the export retry logic decide when to give up? Name the files involved.
```

**Authorship is Claude's own.** Whatever Claude opens on GitHub is authored by the Claude GitHub App, which is Claude's GitHub identity. A draft pull request requested from Slack therefore shows up in the team's review queue like any other pull request.